**Q: Can't I just put `claude-mythos-5` in my request and pay the listed price? A friend told me it's a premium tier anyone can buy.**

Paying isn't what unlocks it. Claude Mythos 5 is available only to organizations that Anthropic has verified through one of its verification programs. The Cyber Verification Program (https://support.claude.com/articles/14604842) is one example of such a program. Verification applies to organizations, and it has to come first: your organization finds the program that covers its use case and applies to that program, and the application is how you request access. The published price of $10 / $50 per million input / output tokens is what verified organizations pay, and the model's status is listed as "Active (verification required)".